Claude Science has several genomics-related use cases in the "Analyze" stage of Anthropic's product guide. For single-cell RNA-seq, it covers clustering, marker identification and treatment-response analysis. For genomics, it runs from FASTQ, a file format for sequencing reads, through alignment, quality control (QC) and variant calling. The list also includes CRISPR screen design and analysis, along with phylogenetic and evolutionary analysis.